**Q: What exactly can I put in `repository_url` when validating a plugin marketplace? I keep getting a 400.**

For the Plugins API's Validate Plugin Marketplace Repository endpoint (Claude Enterprise organizations without HIPAA readiness enabled), `repository_url` is required and must be the `https://` address of the public github.com repository holding the marketplace:

```json
{"repository_url": "https://github.com/example-org/example-marketplace"}
```

You get a 400 if the URL exceeds 2,048 characters, uses another host or scheme, specifies a port other than 443 or 80, embeds credentials, or names anything other than exactly `owner/repo`. A trailing `.git` or `/` is fine. A private or missing repository doesn't cause the 400, since that case comes back as a report with `valid: false`.